Booking requests from a yoga studio's assistant arrive with dates in three different styles, and the optional instructor field is filled in unpredictably. The developer has been pasting sample calls into the tool's description as a workaround.

The Claude API has a dedicated field for this. Adding `input_examples` to a tool definition shows Claude how to call the tool: when to include optional parameters, which formats to use and how to structure nested inputs.

```json
{
  "name": "book_class",
  "description": "Book a yoga class",
  "input_schema": {
    "type": "object",
    "properties": {"date": {"type": "string"}, "instructor": {"type": "string"}},
    "required": ["date"]
  },
  "input_examples": [{"date": "2026-03-14", "instructor": "Mina"}, {"date": "2026-03-15"}]
}
```

It is a plain field on the normal `tools` entry, so it needs no beta header and no beta namespace. The existing `client.messages.create(...)` call stays as it is.